`sub`, `aud`, `iss` and `iat` are the four key claims on a JWT-SVID (a SPIFFE identity issued as a signed JSON Web Token) used with Anthropic's Workload Identity Federation for the Claude API. The JWT-SVID spec defines `sub` as the workload's SPIFFE ID. The caller supplies `aud` when it fetches the token. Neither `iss` nor `iat` is mandated by that spec, yet Anthropic requires both, so you configure your SPIFFE implementation to populate them.